Prompt evaluation is the second module of the Claude Academy course "Claude with Google Cloud's Vertex AI". After an opening lesson that shares the module's name, it covers A typical eval workflow, Generating test datasets, Running the eval, Model based grading and Code based grading, where "eval" is short for evaluation. The module finishes with the Quiz on prompt evaluation.